**Compressing one part of a Claude Code conversation**

A long Claude Code conversation can be condensed on either side of a point you pick in the rewind menu (`/rewind`). When the recent stretch is the bulky part, such as a verbose debugging run, compress from that point onward and regain context window space with **Summarize from here**. When the later messages must stay word for word and the earlier ones can shrink, pick **Summarize up to here**. Afterward, the spot that held the compressed messages shows a marker reading **Summarized conversation**.